**Declaring the wait tool for async tools in the Claude API**

*I'm writing a Messages API loop in Python that runs slow tools in the background. I keep reading about "wait calls". Do I have to design a waiting tool myself, or is there a standard declaration?*

There's a typed declaration. Wait calls are Claude's calls to the wait tool, and you offer that tool by adding an entry to your tools list, on a model that supports async tools. The entry has three fields: `type` set to `wait_20261101`, `name` set to `wait`, and `max_wait_seconds`.

```python
MAX_WAIT_SECONDS = 600

wait_tool = {
    "type": "wait_20261101",
    "name": "wait",
    "max_wait_seconds": MAX_WAIT_SECONDS,
}
```

The value 600 is what Anthropic's async tool loop tutorial chooses for `max_wait_seconds`. Your loop then has to answer the wait calls that Claude makes.